**A line carried over from the starter template**

Ayesha, a lab manager new to Claude Code, followed the "Create your first plugin" guide and turned its sample skill into one that formats equipment logs. It responds when she types its `/<plugin>:<skill>` command. When she simply asks Claude to tidy a log, the skill stays unused, and rewording her request several times hasn't helped.

The template skill in that guide sets this line, and her copy kept it:

```text
disable-model-invocation: true
```

While the line is present, Claude doesn't invoke the skill on its own. Ayesha deletes it because she wants Claude to reach for the skill from a plain request. The same edit applies to any skill Claude should invoke by itself. If the skill still isn't picked, the next causes to check are a description that doesn't match how people ask, then a truncated description.